# Questions and Answers: The Zoom Video SDK .NET Quickstart and Its Wrapper

These answers follow the UI Integration Guide for Zoom Video SDK Windows, which ships with the Zoom plugin in Anthropic's knowledge-work-plugins repository.

**Which projects make up the WPF sample?**
There are two, both in the `videosdk-windows-dotnet-desktop-framework-quickstart` folder: `ZoomVideoSDK.Wrapper` and `ZoomVideoSDK.WPF`. The latter is the C# WPF app.

**Does WPF get its own wrapper?**
No. `ZoomVideoSDK.Wrapper` is the C++/CLI bridge, the layer that connects C# to the native C++ SDK, and it is shared with the WinForms sample. Its files are `ZoomSDKManager.h` and `ZoomSDKManager.cpp`.

**What is inside the WPF project?**
`App.xaml` is the application entry and `MainWindow.xaml` is the XAML layout. The code-behind, `MainWindow.xaml.cs`, uses the Dispatcher for UI-thread work. `ZoomSDKInterop.cs` provides the WPF-specific interop built on BitmapSource, the WPF type for video frames.

**How does a developer start a new C++/CLI wrapper project?**
The guide gives two routes. One is to create a "CLR Class Library (.NET Framework)" project in Visual Studio. The other is to add `/clr` to a C++ project that already exists.

**Which general settings does the guide list?**
Under Configuration Properties → General, Common Language Runtime Support is set to `/clr` and .NET Target Framework to v4.8.

**Where do the native SDK's files get registered?**
Three settings point at the SDK. The include folder belongs in Additional Include Directories, under C/C++ → General. The lib folder belongs in Additional Library Directories, under Linker → General. The `.lib` file itself, shown as `native_sdk.lib` in the guide's template, goes in Additional Dependencies, under Linker → Input.